A language school teaches group lessons in a Zoom meeting embedded in its portal. Students want a camera on/off switch, and teachers ask whether they can turn off the picture from a student whose camera points at the ceiling.

Both are possible with the Zoom Meeting SDK Web Component View, according to the Component View skill in the partner-built Zoom plugin in anthropics/knowledge-work-plugins. `startVideo()` and `stopVideo()` start and stop video and take no arguments. `muteVideo()` mutes or unmutes a given user's video, and it is host only.

```javascript
// Start/stop video
await client.startVideo();
await client.stopVideo();

// Mute/unmute user's video (host only)
await client.muteVideo(userId, true);
```

The portal's developer wires the student switch to the first two calls. The control that uses `muteVideo(userId, true)` belongs on the screen of a teacher who is the host. The skill's examples await all three calls.